# Reference card: where Claude can answer with no up-front thinking

Turning off thinking makes a Claude model respond without thinking first. Three things decide whether a request can do it: the model, the platform and the `thinking` value.

**Supported models**

| Family | Model IDs |
|---|---|
| Opus | `claude-opus-5`, `claude-opus-4-8`, `claude-opus-4-7`, `claude-opus-4-6`, `claude-opus-4-5-20251101` |
| Sonnet | `claude-sonnet-5-5`, `claude-sonnet-5`, `claude-sonnet-4-6` |
| Haiku | `claude-haiku-5-5`, `claude-haiku-4-5-20251001` |

**Platforms**

The feature's status is stable on each of these:

- Claude API
- Amazon Bedrock
- Amazon Bedrock (bedrock-runtime)
- Claude Platform on AWS
- Claude Models on Google Cloud (Anthropic managed)
- Claude Models on Google Cloud (Google managed)
- Microsoft Foundry

It is eligible for zero data retention (ZDR), though restrictions apply to Covered Models.

**Values for three models with an effort limit**

| Model | `thinking` value | Effort allowed |
|---|---|---|
| Claude Opus 5 | `{"type": "disabled"}` | `high` or lower |
| Claude Haiku 5.5 | `{"type": "disabled"}` | `high` or lower |
| Claude Sonnet 5.5 | `{"type": "between_tools"}` | `high` or lower |

These pairings are identical on all seven platforms, so moving a Claude Sonnet 5.5 workload from Amazon Bedrock to Microsoft Foundry does not change the value it takes.

**One exclusive value**

`"between_tools"` belongs to Claude Sonnet 5.5 alone. A model that doesn't accept it, Claude Opus 5 for example, answers with a 400 `invalid_request_error` such as this one:

```text
"thinking.type.between_tools" is not supported for this model.
```

The fix is to replace it with a thinking type that the target model accepts.